An aquarium's exhibit-caption tool narrowly passed its eval on one Claude model tier. The developer skipped a repeat run, reasoning that the next test, a smaller tier, would serve as the check. The smaller tier missed the target, and the developer took that as confirmation.

It confirms nothing. In the model × effort cost walk on the Claude API, a pass of the quality floor (the score registered before testing) is followed by a step down one tier. A fail on that lower tier says nothing about whether the pass above it was real, so stepping down cannot expose a lucky result. The check has to come from the passing cell itself: when its margin over the floor is inside the noise bar, the run-to-run variation of the eval, it gets a second run before it becomes the incumbent and sets the cost to beat.